Frontier cost, the share of spend that goes to the stronger model in a two-model Claude design, scales differently in each strategy. As an advisor, the frontier model is consulted for plans and corrections, so its cost follows how often the executor (the smaller model running the loop) gets stuck. As an orchestrator, the frontier model plans, dispatches, and synthesizes, so its cost follows how hard the pieces of the job are to coordinate.